Comparing the plant drawing with the production export, an operations manager notices two mismatches. The drawing shows an old lathe that appears nowhere in the data, and the data includes a packing unit that nobody ever drew. He asks whether the morning report will quietly leave them out. In the floor view of Claude for Manufacturing's daily-production-report skill, the schematic that places each machine's figures on the plant floor, neither one is dropped. A drawn machine that matches no asset is listed under the schematic in *On the plan, not in the data*. An asset with no machine on the drawing is listed there too, under *Not on the floor plan*. The lists beneath the schematic are printed with their counts. The rule behind this is that nothing is silently dropped, so the manager finds the lathe in one list and the packing unit in the other.